**Pega Blueprint and Its Claude Connector**

Pega Blueprint is an AI-powered application design tool. It appears in the Claude marketplace on claude.com under the tagline "AI-speed application design, built on enterprise-grade best practices." According to that listing, the tool accelerates delivery across the span from early discovery to production go-live, and it keeps governance and best practices front and center along the way.

Two things should be kept apart. Blueprint is the design product, and it has a generation engine that produces application designs. The connector is the link that exposes this engine to Claude via MCP, which here serves as the channel through which Claude reaches Blueprint. Once the engine is available in this way, a user can begin with an idea written in plain language and end with a complete, build-ready application design, all without leaving the conversation.

The connector's list of tools is short. It has one entry:

```
Create_Blueprint
```

The marketplace listing also makes three claims about the character of the designs that come back. First, they follow established architectural patterns rather than ad-hoc structure. Second, security and governance are built into the foundation of a design. Third, data is kept under the customer's control. These three points, like the statement about faster delivery, are the listing's own description of Pega Blueprint.